**Rollback runbook: returning traffic from Claude Fable 5.2 to Claude Fable 5.1**

Use this runbook when a release on `claude-fable-5-2` must be reverted to `claude-fable-5-1`, which is still served.

1. **Separate new conversations from those in flight.** No model released before Claude Fable 5.2 reads its thinking blocks, and that includes Claude Fable 5.1. A long agent session moved back midway continues without that reasoning. Where possible, let open sessions finish on Claude Fable 5.2 and revert only new ones.

2. **Leave stored history untouched.** Claude Fable 5.2, like Claude Mythos 5.2, enforces the history-editing check (the check on changes to earlier turns) for every account. Claude Fable 5.1 did not enforce it that broadly, so this is a breaking change. Rewriting earlier turns of a session that is still draining invites a rejection.

3. **Stay in the same account.** Claude Fable 5.2's thinking blocks are valid only in the account that produced them or one linked to it. Draining through an unrelated account defeats step 1.

4. **Pick the rollback target with the return trip in mind.** Blocks produced by Claude Fable 5.1 can be read by Claude Mythos 5.1, Claude Fable 5.2 and Claude Mythos 5.2; all other models drop them. Claude Fable 5.2 reads earlier models' blocks on the Claude API and, where offered, on Google Cloud Vertex AI, so rolling forward again there keeps the reasoning.

5. **Warn whoever watches spend.** Per MTok, input and output rise from $8/$40 on Claude Fable 5.2 to $10/$50 on Claude Fable 5.1. Batch goes from $4/$20 to $5/$25, and cache reads from $0.20 to $0.25.